# How to launch a Managed Agents session from Rust and open its trace

You have an Anthropic Rust SDK `client`, plus the IDs of an agent and an environment that were created earlier. Four steps take you to a Claude Managed Agents session (beta) with async tools enabled and a $25.00 spending cap.

**Step 1: import the types.** The session types and the money types are in different modules.

```rust
use anthropic::types::beta::sessions::{
    BetaManagedAgentsBudget, BetaManagedAgentsSessionAsyncToolsParams, SessionCreateParams,
};
use anthropic::types::beta::{BetaCurrency, BetaMonetaryAmount};
```

**Step 2: build the cap.** Write the amount in cents, so $25.00 becomes `"2500"`.

```rust
let cap = BetaMonetaryAmount::builder().amount("2500").currency(BetaCurrency::Usd).build();
```

**Step 3: assemble the parameters and create the session.** The existing agent's ID goes into `.agent(...)` and the existing environment's ID into `.environment_id(...)`. After `.build()`, chain the async tools setting and the budget.

```rust
let params = SessionCreateParams::builder()
    .agent(&agent_id)
    .environment_id(&environment_id)
    .build()
    .async_tools(BetaManagedAgentsSessionAsyncToolsParams::enabled())
    .budget(BetaManagedAgentsBudget::limit(cap));
let session = client.beta().sessions().create(params).await?;
```

Decide on the cap before this step, since an existing session cannot be given a budget afterward. The `client.beta()` method adds its beta header itself. If you use a cloud platform's client, only `platforms::aws` and `platforms::google_cloud` have these methods.

**Step 4: print the trace link.** The returned value has an `id`, which completes the URL.

```rust
println!("Trace: https://platform.claude.com/workspaces/default/agents/sessions/{}", session.id);
```

Check which workspace your API key is in. For the Default workspace, leave the URL as shown. For any other, swap `default` for your workspace ID.